### Cancel and archive sub-paths

*Nightly housekeeping on Claude Platform on AWS: cancel stale batches, archive old agents, sessions and workspaces. All POSTs to sub-paths. Actions and CloudTrail types?*

Each of these lifecycle calls has a dedicated IAM action in the `aws-external-anthropic` namespace:

| `POST` route | Action | CloudTrail type |
| --- | --- | --- |
| `/v1/messages/batches/{id}/cancel` | `CancelBatchInference` | Data |
| `/v1/agents/{id}/archive` | `ArchiveAgent` | Data |
| `/v1/sessions/{id}/archive` | `ArchiveSession` | Data |
| `/v1/organizations/workspaces/{id}/archive` | `ArchiveWorkspace` | Management |

A Data event is a high-volume, data-plane operation, and a Management event is a control-plane operation. Since the names start with `Cancel` and `Archive`, the wildcards `Create*`, `Update*` and `Delete*` match none of them.